Your rescaling math can be right in screenshot pixels and still send a click to the wrong place, if the screen's logical coordinates use a different grid from the screenshot. With a factor of 2 between the two grids, for example, a point that Claude's output places at (800, 600) in the screenshot corresponds to (400, 300) in logical terms. This mismatch occurs on HiDPI displays, and the fix for coordinates derived from the Claude API is an additional division by the display scale factor before acting.